**Getting a whiteboard export out of Zoom**

Downloading an exported Zoom whiteboard is done with `GET /whiteboards/export/task/{taskId}`, a path addressed by task ID. Adding `/status` to it, as in `GET /whiteboards/export/task/{taskId}/status`, returns the generation status of the export instead of the export itself. The export is created in the first place by `POST /whiteboards/export`. In the Zoom plugin's inventory of the Zoom Whiteboard API, these three task-based calls make up the Export tag.